**Q: What does lead-finder's finished customer profile look like?**

The lead-finder skill in Anthropic's Small Business plugin writes the Ideal Customer Profile in two parts, in the owner's language, using this template:

```
Best customers look like:
  <industry or trade>, <size band>, <geography>
  usually found via <channel>
  first purchase is typically <product or service>

Worst customers look like:
  <the counter-pattern, when it's clear>
```

The first part describes the best customers by industry or trade, size band, geography, the channel they are usually found through and their typical first purchase. The second part gives the counter-pattern, which is what the worst customers share, and it is stated when that pattern is clear.